# Troubleshooting Guide: Missing Video or Silent Audio in the Zoom Video SDK

According to the session lifecycle reference in the partner-built Zoom plugin for Claude (found in Anthropic's `knowledge-work-plugins` repository), calling APIs in the wrong sequence is behind many "video not showing" and "audio not starting" reports. It says many, not all, so call order is a sensible place to begin rather than a guaranteed cause. The questions below follow that reference's guidance.

**Does a web app ask for the media stream too early?**
Find where the code calls `client.getMediaStream()`. On Web, that call is only valid once `join` has happened. If it comes before `join`, move it later. The reference singles this timing out as a common gotcha.

**Does the app react to events?**
Rendering in the Video SDK is event-driven, meaning the display is updated in response to events. Check three things. The app should listen for join and leave events. It should also listen for changes in peer video state, a peer being another participant in the session. Finally, it should attach video elements when peers start video and detach them when peers stop.

**Is the app built on the UI Toolkit?**
In that case the reference advises letting the Toolkit manage most of the lifecycle and rendering. When the missing piece is something custom, such as a snapshot or screen-share detection, first confirm whether the Toolkit exposes it or whether the underlying SDK APIs must be used.